The `messages` array stays the same for every model when a Claude API conversation with preserved thinking switches models, and that includes its `thinking` blocks. One exception exists: a model that doesn't accept `role: "system"` messages gets requests without them. The beta header and the `block_binding` field also remain in place across the switch. The API accepts the `block_binding` object wherever the request's `thinking` type allows it, and on every model that runs the preserved-thinking check that type is `adaptive`.